The Zoom plugin's `video-sdk/windows` skill, in Anthropic's `knowledge-work-plugins` repository, pairs each Windows UI framework with one way of integrating the Zoom Video SDK for Windows. Win32 calls the SDK directly and uses the Canvas API. WinForms goes through a C++/CLI wrapper, the layer that exposes a native C++ library to .NET, combined with raw data. WPF also uses a C++/CLI wrapper, combined with BitmapSource.